A wedding photographer has gathered all her addresses into Outlook on Windows: a Gmail account for bookings, an old Yahoo address, and a studio address from her web host that connects over IMAP. She would like Claude to help with booking emails in the Gmail account and cannot get it working there.

The account type is the cause. Claude for Outlook does not support Gmail, Yahoo, iCloud, IMAP, or POP accounts added to Outlook. Microsoft states that Outlook on Windows does not support add-ins on these accounts, and Claude for Outlook is an add-in. All three of her addresses fall on the unsupported list, even though they appear in the Outlook window. Claude for Outlook requires a mailbox on Exchange Online through Microsoft 365, so she would need such a mailbox to use it.